`for _ in range(5):` opens a dedicated Python block that resumes Claude API turns stopped with `pause_turn` (the server-side tool loop reached its iteration limit). Place it right after every request, before any other `stop_reason` check:

```python
for _ in range(5):
    if response.stop_reason != "pause_turn":
        break
    messages.append({"role": "assistant", "content": response.content})
    # once a response has a container, also pass container=<last container.id>
    response = client.messages.create(
        model="claude-opus-5-6", max_tokens=16000, messages=messages, tools=tools
    )
if response.stop_reason == "pause_turn":
    raise RuntimeError("giving up: turn still paused after 5 resumes")
```

Each pass stores the paused content as an assistant message and repeats the call.